While reviewing a teammate's pull request, Hiro notices that the reply to a file removal contains the same identifier twice, under two different names. The teammate's code reads the shorter one, and Hiro wonders whether the choice matters.

It does. In the response of the Compliance API's Delete file endpoint (`DELETE /v1/compliance/apps/chats/files/{claude_file_id}` in the Claude API), the `id` field is deprecated, and `claude_file_id` is the field to use:

```json
{
  "claude_file_id": "claude_file_xyz789",
  "id": "claude_file_xyz789",
  "type": "claude_file_deleted"
}
```

Because `id` always has the same value as `claude_file_id`, switching changes nothing in what the code records. Hiro can ask for a one-line edit that reads `claude_file_id` in place of `id`. The endpoint deletes files permanently, so checking the edit against a live call costs a file.